A helpdesk bot already reaches a ticketing system through a remote tool server. When the developer added a second server for the company wiki to the list of connections, the request began failing with a validation error.

The bot uses the MCP connector (beta `mcp-client-2025-11-20`), which lets Claude call tools on remote MCP servers from the Claude Messages API. Listing a server in `mcp_servers` is half the setup. Every server there must be referenced by exactly one `mcp_toolset` entry in `tools`, and omitting that entry is rejected as a validation error. The toolset's `mcp_server_name` must match a `name` in `mcp_servers`. The corrected Python arguments to `client.beta.messages.create(...)` are:

```python
mcp_servers=[
    {"type": "url", "url": tickets_url, "name": "tickets"},
    {"type": "url", "url": wiki_url, "name": "wiki"},
],
tools=[
    {"type": "mcp_toolset", "mcp_server_name": "tickets"},
    {"type": "mcp_toolset", "mcp_server_name": "wiki"},
],
```